**Glossary: five terms in Claude Managed Agents, with their Ruby spelling**

These entries use the `anthropic` Ruby gem, where Managed Agents calls sit under `client.beta`.

**Agent.** The object that carries the model, the system prompt and the tools. Ruby writes these settings as `model`, `system_` and `tools`, and passes them to `client.beta.agents.create`.

**Environment.** A resource made by `client.beta.environments.create` from two arguments, a `name` such as `"my-dev-env"` and a `config` hash such as `{type: "cloud", networking: {...}}`. The returned object has an `id` of the form `env_...`.

**Session.** What `client.beta.sessions.create` starts. A session cannot come before its agent: `client.beta.agents.create()` is always the first step, and the session then points at the result.

**Agent reference.** The value of the session's `agent` parameter. The short form is the bare ID, and the typed form is a hash of exactly the keys `type`, `id` and `version`, where `type` is `"agent"` and the other two are read from the agent object.

```ruby
# Short form
client.beta.sessions.create(
  agent: agent.id,
  environment_id: environment.id
)

# Typed form
client.beta.sessions.create(
  agent: {type: "agent", id: agent.id, version: agent.version},
  environment_id: environment.id
)
```

**Override.** A change to `model`, `system_` or `tools` that lasts for a single session. It is requested by passing the `agent_with_overrides` form of `agent` when the session is created. An override is an adjustment to an agent that already exists, so it does not remove the need to create one, and other sessions that use the same agent are unaffected by it.